Self-service enablement lets an organization admin turn on the Compliance API for an eligible standalone Claude Console test organization and then query the Activity Feed with a new Admin API key. No Claude Enterprise organization is needed when the feed is the only thing under test. Eligibility shows on the Compliance page at `platform.claude.com/data-controls/compliance`: a page-not-found error, or a page without the **Compliance API** section, means the organization is not eligible.